**Q: What's a sturdy way in Python to pull a one-letter answer out of a Claude Messages API response and fail loudly if it's junk?**

Select the block by `type`, trim it, then compare it with the allowed values. Here `message` is the response from `messages.create`:

```python
answer = next(
    (block.text.strip() for block in message.content if block.type == "text"), None
)
if answer not in ("A", "B", "C"):
    raise ValueError(f"Unexpected answer: {answer}")
```

Filtering on `type` matters because a model such as `claude-opus-5-6` may put a `thinking` block before the text, or skip thinking on an easy question. The `strip()` call removes surrounding whitespace. If no `text` block exists, `answer` is `None`, which fails the same check and raises the error.